**I've been wiring up the Zoom Contact Center Campaign SDK, and I remember the engagement events being hyphenated, like the video ones. So it's `engagement-started`, right?**

No, those two names use underscores. According to the Contact Center Web Reference Map in the Zoom plugin from Anthropic's knowledge-work-plugins repository, the Campaign SDK events are `open`, `close`, `show`, `hide`, `engagement_started` and `engagement_ended`. That makes six events: four single-word names and two engagement events written with an underscore. The hyphenated style you remember belongs to a different list in the same map, the video client events, which include names such as `video-start` and `video-end`. For the Campaign SDK, write `engagement_started` and `engagement_ended` exactly as shown.